# The ChEMBL connector in Claude: an overview

Drug discovery depends on knowing which molecules have been tested against which biological targets, and with what result. The ChEMBL connector brings that record into Claude. It links Claude to ChEMBL, a manually curated repository of bioactive molecules with drug-like properties, the biological targets they act on, and quantitative measurements of their activity. The integration relies on Claude's ability to use remote connectors.

ChEMBL is an open-access database maintained by the European Bioinformatics Institute (EMBL-EBI), and the connector reaches its most recent version. The database holds over 2 million bioactive compounds and 15+ million activity measurements, with data from 76,000+ scientific publications.

Claude works with this data through six primary tool calls, each covering a different facet of the database:

- `compound_search`, for finding molecules
- `target_search`, for finding biological targets
- `get_bioactivity`, for quantitative activity measurements
- `get_mechanism`, for mechanisms of action of approved drugs
- `drug_search`, for drugs and clinical candidates by therapeutic indication
- `get_admet`, for calculated properties used to judge drug-likeness

On the provider side, the connector queries ChEMBL's RESTful API and SQL database. The records there are standardized and manually curated, and they were extracted from three kinds of material: medicinal chemistry literature, clinical trials databases, and high-throughput screening campaigns. All bioactivity data carries confidence scores and data validity flags, along with full provenance, meaning that a measurement can be traced back to the original publication.